To keep an unwanted behavior from recurring in Claude Code, a user can turn it into a hook rule, either by stating the behavior outright or by having the conversation analyzed for it. Both routes go through `/hookify`, the main command of the hookify plugin that Anthropic publishes in the anthropics/claude-plugins-official repository on GitHub. Its argument is optional, and the command file's hint describes it as "Optional specific behavior to address".